Getting from an issue to an open pull request involves reading the issue, writing the code, running the tests and opening the PR. Anthropic says that Claude Code performs each of these steps, working with the developer's command line tools as well as with GitLab and GitHub. On the Claude Code product page, the capability is titled "Turn issues into PRs".